**Copying earlier third-party sessions into an organization's session store**

A computer running Claude Desktop may hold third-party sessions that were stored before any organization ID was configured. The app can copy them into the organization's session store as a background job that happens once for each device. Two conditions must both hold: `deploymentOrganizationUuid` has a value, and `claudeAiImport.automatic3pImport` is `true`. That boolean subfield is off by default (`false`), does not depend on `enabled`, and shipped as beta on 2026-09-02 in v1.44121.1.